**Q: My understanding is that running agents side by side is good for risk assessment, while open research projects call for a full multi-agent system. Have I got that right?**

You have, going by the pattern selection guide in Anthropic's "Building Effective AI Agents." It says parallel workflows, where agents work at the same time and independently, work best when multiple perspectives improve quality, when independent analyses can run simultaneously, when speed matters more than coordination overhead, or when risk assessment requires diverse viewpoints.

For multi-agent systems, it names four best uses: complex problem-solving that requires diverse expertise, research and analysis projects, dynamic customer interactions spanning multiple systems, and strategic planning and decision support.